**Can I assume `actor.user_id` always exists on rows from `/v1/organizations/spend_limits/effective`?**

The schema doesn't guarantee it, so check `actor.type` first. In List Effective Spend Limits, the Claude API endpoint for Claude Enterprise organizations, `actor` is one of two object types.

A `user_actor` is a user within the organization and has `user_id`, `name`, `email_address` and `deleted`:

```json
{
  "deleted": true,
  "email_address": "email_address",
  "name": "name",
  "type": "user_actor",
  "user_id": "user_01WxYzAbCdEfGhJkMnPqRsTu"
}
```

A `scoped_api_key_actor` is a scoped Admin API key acting on behalf of the organization. Its identifier is `scoped_api_key_id`, and it has no `user_id` field. A parser that branches on `type` handles both variants correctly.